The Claude Code Migration Kit organizes a language migration into six steps:

1. Create the map and the rules.
2. Stress-test the rules.
3. Translate everything.
4. Compile.
5. Run it.
6. Match behavior.

Step 5 means hello world and then smoke tests, which the kit calls the cheap end-to-end proof before the expensive one. Step 6 either burns down the inherited test suite or builds a parity referee against the old code, and `prompts/06-post-parity.md` is used after that step's gate.